**Stepping through recent side questions in Claude Code**

To move among recent side questions and return to the live answer, a Claude Code user presses `Shift+←` and `Shift+→`, or else `[` and `]`. The plain arrow keys, `←` and `→`, did this job until version 2.1.257 replaced them. The feature being browsed is the history of the `/btw` command.